An intern at a community theater is extending a script-formatting tool that calls Claude in Microsoft Foundry. He signs in to Azure successfully and gets a fresh Microsoft Entra ID token, yet every request ends in `403 Forbidden`. Fetching another token changes nothing.

A `403 Forbidden` response from Claude in Microsoft Foundry can mean that the Azure account lacks the necessary permissions. Azure manages these permissions with role-based access control (RBAC), in which an account is assigned a role for a resource. The fix is to make sure that the intern's account has an appropriate Azure RBAC role for the Foundry resource, for example **Foundry User** or **Cognitive Services User**.

This differs from `401 Unauthorized` or `Invalid API key`, where the thing to check is the credential itself: an API key that may be wrong, or an Entra ID token that may have expired.